To pick a model for a code review bot, a developer runs the same pull requests through several Claude models on the Claude API. She changes only the model name and leaves every optional setting out, believing this makes the comparison even.

One setting still differs between her runs. The effort parameter, which steers adaptive thinking (the mode where the model decides how much to think), has a default that depends on the model:

| Model | Default effort on the Claude API |
| :--- | :--- |
| Claude Opus 4.6 | `high` |
| Claude Fable 5.2 | `high` |
| Claude Opus 5.6 | `medium` |
| Claude Sonnet 5.6 | `medium` |
| Claude Haiku 5.5 | `medium` |

So her Claude Opus 4.6 run used `high` while her Claude Opus 5.6 run used `medium`. To control this variable, she should set effort explicitly in each request and record the value with the results.